**Q: My task in Adspirer Social Ads isn't just one thing. I need some reporting, some creative work and some optimization together. Is there a skill meant for that?**

Yes, `adspirer-paid-social` is the one. This skill in the Adspirer Social Ads plugin for Claude plans and coordinates Meta and TikTok advertising through Adspirer. It has three stated uses: paid-social strategy, campaign planning, and tasks that span reporting, creative and optimization. Your situation matches the third. The plugin has narrower skills for each of those areas, and `adspirer-paid-social` is the skill described as handling work that crosses them.